**What command puts a new MCP tunnel connect token into Kubernetes?**

*New to this. The Owner sent a replacement connect token for our Claude Enterprise MCP tunnel on Helm, and we store the token ourselves. What key name does the Secret need?*

The key is `connect-token`. This command reads the token silently at a prompt and pipes it to `kubectl` through stdin:

```bash
(
  printf 'Connect token: '; read -rs TOKEN; echo
  [ -n "$TOKEN" ] && printf %s "$TOKEN" |
    kubectl -n mcp-tunnel create secret generic "tunnel-connect-$(date +%Y%m%d%H%M)" \
      --from-file=connect-token=/dev/stdin
)
```

An empty entry creates nothing. On success, `kubectl` prints the new Secret's name, a timestamped one starting with `tunnel-connect-`, which you then set in `tunnel.connectTokenSecret`. If your install uses a different install name, put it in place of `mcp-tunnel`.